**Missing tool content with `otlpContentCapture`**

`otlpContentCapture` adds content to the OpenTelemetry export of Claude Desktop on third-party (3P), but Claude Desktop 20.24353.0 or later leaves the text out of some tool records. The call with which Claude saves to a project's memory from the project's chat arrives without its text. If you don't capture model responses, the results of Claude's tools that read other chats and sessions also arrive without text. The same text can still arrive in other events.